Key endpoints, authentication requirements and data models are the three things to identify in a service's API documentation when planning a Model Context Protocol (MCP) server for it. With those known, the next job is a list of endpoints to implement, which puts the most common operations first and gives priority to comprehensive API coverage. This planning sequence is step 1.4 of the mcp-builder skill in Anthropic's anthropics/skills GitHub repository.